An auditor reviewing California claims needs the state's Medicaid manual sections, and her download script keeps getting turned away. She also wants to know where pharmacy fits. The state Medicaid policy checklist in the fraud-detection skill of Anthropic's anthropics/healthcare repository covers both points.

It records that the Medi-Cal manuals, indexed at https://mcweb.apps.prd.cammis.medi-cal.ca.gov/publications, cover 26 communities and are split into per-section PDFs. Each PDF's path follows this pattern, where the slug is the section's file name:

```
/file/manual?fn=<slug>.pdf
```

Requests made with curl, the command-line download tool, return 403 errors, which matches her script's failures. As for pharmacy, the checklist notes that it is carved out to Medi-Cal Rx.